**Our Claude Code MCP allowlist names only our deployment servers by URL. What happens to a local MCP server that runs as a command on my laptop?**

It is blocked. `allowedMcpServers` can name approved servers by URL with `serverUrl` entries, as in these managed settings:

```json
{
  "allowManagedMcpServersOnly": true,
  "allowedMcpServers": [
    { "serverUrl": "https://deploy.example.com/*" }
  ]
}
```

Because every entry in this list is a URL, local MCP servers that run as a command on the engineer's machine are blocked. `allowManagedMcpServersOnly` makes this managed list the only allowlist that applies.

The restriction matters because local MCP servers run outside Claude Code's sandbox, which covers only the shell commands Claude runs. The MCP settings are what restrict those servers.